A platform administrator schedules an unattended Python job in which Claude agents check configuration files. He expected an approval question before each action and saw none. The log also shows a successful Bash call, although he never listed Bash.

Both observations are normal for the Claude Agent SDK. It has no interactive permission prompts, and tool calls follow the permission rules he configures. For a dynamic workflow, the Claude Code feature that runs a Claude-written orchestration script in the background, he should set an explicit `allowed_tools` list, whose tools the SDK auto-approves:

```python
options = ClaudeAgentOptions(
    allowed_tools=["Read", "Write", "Edit", "Glob", "Grep", "Workflow"],
    permission_mode="acceptEdits",
)
```

The Bash entry comes from an exception: non-interactive runs auto-allow read-only commands and deny the rest, so a read-only call can succeed outside the allowlist. Dynamic workflows need Claude Code v2.1.154 or later (Python SDK 0.2.90 and later bundle a compatible CLI).